**"I can't reach that" in one channel but not another**

In #backend, a developer regularly has Claude look at GitHub repositories. In the newly created #mobile-launch channel, the same kind of request gets a reply that Claude can't reach it. Rewording the request three times changes nothing.

When Claude Tag (Claude in Slack) says it can't reach something in a channel, the likely cause is that the channel wasn't granted that access. Access in a channel belongs to the channel: Claude uses the channel's connections, the tools such as GitHub or Drive that an admin linked for it.

To check, the developer clicks **Configure** in the footer of a Claude reply, or sends `@Claude !configure`, while signed in to the Claude organization on claude.ai. The **Tools and access** tab lists **Connections**, which can be seen but not changed there. If GitHub is missing, the developer asks an admin to grant it to the channel.